**Speeding up one cloud session without changing defaults**

To get quicker responses in a single Claude Code cloud session while leaving saved preferences alone, a user has a command that never writes a default: `/fast on`, which turns on fast mode for the current session only. Browser users at claude.ai/code can instead open the model menu on the message box and flip fast mode there. If no switch appears in that menu, either the plan doesn't include fast mode or the selected model doesn't support it.